Wanting zero data retention (ZDR) for your company's own use of Claude on Amazon Bedrock means asking your Anthropic account team how to start. Offering ZDR to your end customers has a separate setup procedure, and Enterprise Frontier Safeguards (EFS) on Amazon Bedrock has another. All three share one trait: the link between the AWS account and Anthropic begins in AWS. They are exceptions to the standard steps for a linked cloud account, the steps by which an organization normally proves that it administers an account.